A subset of a ledger can be reported as though it were the whole book. This happens with QuickBooks aging reports, which overflow the output limit unless the call is constrained with something like `top_n`. Once constrained, the call computes its `summary` block from the returned rows alone, without flagging the result as partial or truncated. Anthropic's Small Business plugin lists this as Trap 1 in `quickbooks-report-traps.md`.